A real-estate listing tool sends requests to Claude through three AWS routes. A developer wants to switch on a pre-release capability and has one helper that adds the same opt-in everywhere. He is unsure whether that single mechanism is right.

Beta features are enabled differently depending on the route:

- **Claude Platform on AWS** (operated by Anthropic): betas pass through with `anthropic-beta` headers, subject to some feature limitations.
- **Amazon Bedrock `bedrock-mantle`**: the `anthropic-beta` header, for the beta features Amazon Bedrock supports.
- **Amazon Bedrock `bedrock-runtime`**: the `anthropic_beta` field of the InvokeModel request body, again for the beta features Amazon Bedrock supports.

His helper needs a branch. It sends a header spelled with a hyphen on the first two routes and a body field spelled with an underscore on the third. He should also confirm that Bedrock supports the beta before relying on it there.